The Code of Conduct for Anthropic's anthropics/claude-code-action repository on GitHub names five examples of unacceptable behavior. These are the use of sexualized language or imagery, and sexual attention or advances of any kind; trolling, insulting or derogatory comments, and personal or political attacks; public or private harassment; publishing others' private information, such as a physical or email address, without their explicit permission; and other conduct that could reasonably be considered inappropriate in a professional setting.